**Q: Why does my litigation-legal portfolio rollup name the high-risk matters but only give a number for the medium ones?**

That is how the template in the `/portfolio-status` skill (Anthropic's claude-for-legal repository) is laid out. In the "By risk" table, Critical and High matters are listed by slug, the identifier each matter has in the log. Medium and Low rows show a count only. To see the medium matters expanded, run:

```
/portfolio-status --risk=medium
```

The "Upcoming deadlines" table beneath it sorts deadlines into three windows: within 14 days, 15–30 days and 31–60 days. A matter whose `next_deadline` has already passed is flagged separately, in the anomalies part of the report.